`none` is one of the `gap_type` values in the gap-surfacer skill of Anthropic's claude-for-legal regulatory-legal plugin. It means the company's policy already covers the regulatory requirement. Such entries are logged for audit trail only and receive no automatic reminder. The skill says the value should be rare, and it offers a diagnostic: if most entries are `none`, the policy diff is probably running against the wrong policy.